Amara has configured MCP servers on her Claude agent, but its cloud environment uses limited networking and the servers' endpoints are not among the listed domains. The Anthropic Terraform provider, in public beta, has a switch for this on the `anthropic_beta_environment` resource: `config.cloud.networking.limited.allow_mcp_servers`.

This Boolean permits outbound access to MCP server endpoints configured on the agent, beyond those listed in `allowed_hosts`, the list of domains that the container can reach. It defaults to `false`, so Amara has to turn it on:

```terraform
networking = {
  limited = {
    allow_mcp_servers = true
    allowed_hosts     = ["api.example.com"]
  }
}
```

Removing the line from the configuration keeps the current value. If she later wants the access closed, deleting `allow_mcp_servers = true` will not do it; the setting has to be written as `false`.